`permissions.additionalDirectories`, the Claude Code key that adds working directories beyond the starting one, can be set in any settings file: user, project, local or managed. Project and local entries come with limits on the sandbox write access they give. Entries in a project's `.claude/settings.json` take effect only after you accept the workspace trust dialog for that folder, the same condition that applies to `allow` rules. The `--add-dir` flag and the `/add-dir` command add directories for one session alongside the key.